At a software company, an IT administrator named Tomasz has used seat tiers as a gate: the type of seat a person held, Standard or Premium, decided which Claude tools that person could open. He wants the sales team to stay out of Claude Code and Cowork after the company's Claude Enterprise organization is migrated.

Seat tiers won't do that job anymore. Anthropic is replacing Standard and Premium with one Claude Enterprise seat billed by usage, and under that model the seat no longer controls which tools a user can access. Admins manage tool access through role-based access controls (RBAC) instead. For an organization that needs to restrict specific users from tools like Claude Code or Cowork, Anthropic recommends configuring RBAC policies before migrating, so Tomasz should build his now rather than after the flip.